Before writing any code for a concert-ticketing support assistant, the tech lead has to fill in one line of the design document: how the service will reach Claude, given that the company runs everything on AWS. Two options appear in the team's notes, and someone has guessed that one replaced the other.

Neither replaced the other. Claude Platform on AWS and Amazon Bedrock coexist, and the choice follows the need. Claude Platform on AWS, which Anthropic operates, is the pick for AWS-native IAM access control and billing together with full Anthropic API parity (some per-feature exceptions apply). Bedrock, which AWS runs as a partner, is the pick when a project needs Bedrock's own ecosystem, and it comes with a feature subset and varying release schedules.

This assistant needs AWS permissions, AWS billing and the first-party API surface, so the lead writes down Claude Platform on AWS.